Burned once by an offset-based API whose rows shifted mid-download, a backend developer at a recipe sharing site plans to fetch each day of Claude Code usage twice and compare the copies. The Claude Code Analytics API, part of the Admin API, makes that check unnecessary. It paginates with a cursor, an opaque token that encodes the position of the last record returned. Each pagination session also keeps a consistent data boundary, so newly arriving data causes neither skipped nor repeated records.

To rely on this, the developer passes each response's `next_page` value as the `page` parameter and continues until `has_more` is `false`. Rows sharing an email address are not pagination duplicates: one user can have several records for a day, one per combination of dimension values such as `terminal_type` and `is_remote`.